A fitness-studio chain's agent looks up class rosters through external tools. Its developer has two questions while moving to AWS: where the address and password of the tool server go, and what happens when colleagues publish a "cancel class" tool next month.

In Claude Managed Agents on Amazon Bedrock (beta), an MCP server is an AgentCore Gateway, and the agent names it by Amazon Resource Name (ARN), not by URL. The gateway holds the credentials for its tools and sets the tool names.

As for the new tool, the MCP toolset's permission policy also covers tools that the gateway adds later. Under `auto`, the default where it is available, "cancel class" could run without approval. Setting the toolset's `default_config.permission_policy` to `{"type": "always_ask"}` makes such calls wait for a person.